**Sometimes I already know what a shopper needs from the page they came from. It feels wasteful to have my commerce agent spend a turn fetching the matching instructions. Can I avoid that?**

You can, and Anthropic recommends it. Its commerce agents guide, dated September 2, 2026, notes that loading a skill (a set of instructions pulled into the main agent) costs a model turn. When a skill is predictable from a signal you already have, the guide advises injecting it from the harness before the first model call. The page the user arrived from is the example it gives of such a signal. The instructions are then in place when the model is first called, and the extra turn to load the skill is skipped.